**Eval (for choosing a Claude model)**

An eval is a set of cases that you run every candidate Claude model on. Each case has two parts: one input that your prompt will see, and the answer you expect back. A person writes that expected answer by working from the input, and does so before any model has run. Every run of a model over the cases then receives a score reflecting how many of them the model got right.